**`self` as the exception in two-tier research**

`{"type": "self"}` on a Claude Managed Agents (beta) roster lets the lead spawn a copy with the same model, system prompt and tools, minus the ability to delegate further. In the two-tier research pattern, where a cheaper worker does the reading, this entry has a narrow use: a sub-analysis that needs the lead's full capability. The example lead, on `claude-opus-5-6`, is told to "Plan the work." and also: "Keep verification and the final synthesis for yourself; spawn a copy of yourself only for a sub-analysis that needs your full capability." Planning, verification and synthesis are not passed to the cheaper worker.